# Five slips to avoid when typing a Claude Managed Agents script from memory

Claude Managed Agents is in beta, and the Anthropic Python SDK calls below sit under `client.beta` on a `client = Anthropic()`. An agent defines the model, system prompt and tools; an environment defines the sandbox; a session is the agent running in it.

**Slip 1: putting the system prompt under the wrong keyword.** It belongs in `system`, and the call's result offers `agent.id` and `agent.version`.

```python
agent = client.beta.agents.create(
    name="Coding Assistant",
    model="claude-opus-5-6",
    system="You are a helpful coding assistant. Write clean, well-documented code.",
    tools=[{
        "type": "agent_toolset_20260401",
        "configs": [
            {"name": "web_search", "enabled": False},
            {"name": "web_fetch", "enabled": False},
        ],
    }],
)
```

**Slip 2: assuming both session keywords end in `_id`.** Only the environment's does, although both receive IDs.

```python
session = client.beta.sessions.create(
    agent=agent.id,
    environment_id=environment.id,
    title="Quickstart session",
)
```

**Slip 3: handing the event calls the agent's ID.** Streaming and sending both take `session.id`.

**Slip 4: sending before the stream exists.** The `send` call goes inside the `with` block, after the stream opens and before the loop.

```python
with client.beta.sessions.events.stream(session.id) as stream:
    client.beta.sessions.events.send(
        session.id,
        events=[{"type": "user.message",
                 "content": [{"type": "text", "text": "Write a script that counts words"}]}],
    )
    for event in stream:
        match event.type:
            case "agent.message":
                for block in event.content:
                    if block.type == "text":
                        print(block.text, end="")
            case "agent.tool_use":
                print(event.name)
            case "session.status_idle":
                break
```

**Slip 5: reading every event the same way.** Text from an `agent.message` lives in the `text` blocks of `event.content`, whereas an `agent.tool_use` gives the tool's name in `event.name`. The first agent message does not mark the end of the work; the `break` belongs on `session.status_idle`, which arrives when the agent has finished.